The same test passes on Monday and fails on Tuesday, although Aiko changed nothing in her customer-reply plugin for Claude Code. Her check reads "the answer should be good and helpful" and is applied to several pages of text.

This is how an `llm` grader in `claude plugin eval` (Claude Code v2.1.269 or later) can behave. It asks a judge model for a verdict, so the answer can differ between runs, and the variation grows with the length of the text the judge has to read. Aiko should keep `llm` graders for short outputs and rewrite the rubric as concrete PASS and FAIL conditions in `graders/criteria.md`:

```markdown
---
type: llm
---

PASS if the reply apologizes once and states the new delivery date.
FAIL if the delivery date is missing or the reply blames the customer.
```